**Q: Why did Anthropic fold Cowork and Design into regular Claude? Was nobody using them?**

Low usage wasn't the reason Anthropic gave. In its September 16, 2026 announcement, the company said it had built Claude Cowork as a separate place for bigger work and Claude Design for visual work, and that people used both. According to Anthropic, users reported two problems. The frustrating part was deciding where a task belonged, and work they had started in one product didn't carry into the other. Anthropic summed up its response as "So we stopped making you choose." After the merger, what Cowork and Design can do is available from any Claude conversation.